Per-turn retries and parameter changes are a control in the Claude SDK tool runner (beta), the helper that loops over API calls and tool executions. The typical use is a truncated turn: raise `max_tokens` and re-run that turn, without leaving the runner for a hand-written loop. A separate setting, `max_iterations`, works at a different level. It bounds the whole loop, which otherwise continues until Claude stops calling tools.